**Which request fits your question? A guide to Lacuna Research**

Lacuna Research is listed on the Claude marketplace as a connector for literature search over 2.3 million ML and AI papers, offering full text, author profiles and research directions. What to ask Claude for depends on what you already have and what you want back.

**You have an identifier.** An arXiv ID, a DOI or an OpenReview link is enough for Claude to look up that specific paper directly.

**You have only a subject or a name.** Ask for a search. Five kinds of things are searchable: papers, authors, venues, institutions and research directions.

**You want people.** There are three routes to researchers. Claude can find them by the topic they are working on, by the institution where they are, or by the venue where they publish.

**You want the shape of a field.** Ask Claude to map the research area. The result can include the main lines of work and the leading authors, along with generated research hypotheses.

**You want something to run or download.** Ask for the materials tied to a paper. Claude can locate linked code repositories, datasets and models, and the hosts named for these are GitHub, Hugging Face and Zenodo.

These requests can be chained: an area map can suggest authors to look into, and their papers can then be checked for linked code.